**Briefing: what the write-spec skill tells Claude to produce**

The write-spec skill belongs to Anthropic's product-management plugin, which is designed primarily for Cowork and also works in Claude Code. It turns a problem statement or feature idea into a feature spec or product requirements document (PRD), and it is invoked as follows.

```
/write-spec $ARGUMENTS
```

The argument is a feature or problem statement. Several of the skill's instructions shape the document that results.

**Format.** Claude is told to write in markdown with clear headers and to keep the document scannable. The test is that busy stakeholders should be able to get the gist from the headers and bold text alone.

**Stance on scope.** The skill instructs Claude to be opinionated about scope, on the grounds that a tight, well-defined spec is better than an expansive vague one. When a user's idea is too big for one spec, Claude should suggest breaking it into phases and then spec the first phase.

**Success metrics.** These are the measures that show whether the feature worked, and the skill wants them specific and measurable. It cites "improve user experience" as the vague kind to avoid.

**Open questions.** This part of a spec lists questions that need answers before or during implementation. The skill requires them to be genuinely open, so Claude is told to leave out any question that it can answer from context.